**`ZoomCCInterface` and app lifecycle callbacks**

`ZoomCCInterface` is where an iOS app's delegate lifecycle methods should be wired, according to the iOS Common Issues page in the contact-center skill of the Zoom plugin for Claude. The page names it in the entry "App Background/Foreground Breaks Session". The cause stated there is that app lifecycle callbacks are not forwarded to the SDK, so the session breaks when the app moves between background and foreground. Connecting the app delegate's lifecycle methods to `ZoomCCInterface` is the fix.